**The newest turn is the place for changing values**

The newest turn of a conversation is where values such as the date or a mode belong when you call Claude models with preserved thinking, Claude Mythos 5.1 for one. Rebuilding the system prompt to hold them changes the prefix, the content that precedes existing thinking blocks. A system prompt with today's date shows the risk: the date rolls over at midnight, the thinking already in the conversation turns invalid, and the next request can fail the prefix check.